The team behind a restaurant reservation chatbot wrote it in Java and now wants to reach Claude through Amazon Bedrock. One engineer has started hand-writing requests for the cloud endpoint. That work is unnecessary, because the Anthropic Java SDK supports cloud platforms through separate add-on dependencies. Each provides a platform-specific `Backend` implementation, the object that connects the client to that platform.

The add-on is installed alongside the base `anthropic-java` dependency, which supplies `AnthropicOkHttpClient`, and both must use the same version:

```kotlin
implementation("com.anthropic:anthropic-java:3.27.0")
implementation("com.anthropic:anthropic-java-bedrock:3.27.0")
```

The backend then goes to `.backend()` on `AnthropicOkHttpClient.builder()`. For Bedrock's `bedrock-mantle` endpoint:

```java
AnthropicClient client = AnthropicOkHttpClient.builder()
    .backend(BedrockMantleBackend.fromEnv())
    .build();
```

The same pattern of artifact plus backend applies to Google Cloud, Claude Platform on AWS and Microsoft Foundry.